The model and token usage of a compaction are found, in Claude API tracing, on the spans for that compaction's model requests. This placement dates from December 16, 2026, when tracing (the export of OpenTelemetry spans) was extended to compactions in Claude Managed Agents sessions. A query built to pull those two values from the compaction span itself, `anthropic.compaction`, needs to be changed.